**Every Claude example I find uses `{role, content}` objects. Do C#, Go and Java do that too?**

Those three Anthropic SDKs build a user message, the text you send to Claude through the Messages API, in their own way. C# has a dedicated type:

```csharp
new UserMessageParam { Content = "Hello, Claude" }
```

Go wraps a text block in a user message:

```go
anthropic.NewUserMessage(anthropic.NewTextBlock("Hello, Claude"))
```

Java adds it on the params builder:

```java
MessageCreateParams.builder()
    .model(Model.CLAUDE_OPUS_5_6)
    .maxTokens(1024)
    .addUserMessage("Hello, Claude")
    .build()
```

The plain-map style you've been seeing belongs to Python, TypeScript, PHP and Ruby, where `role` is set to `user` and `content` holds the text. In PHP, for instance, that is `['role' => 'user', 'content' => 'Hello, Claude']`.